During a code review, a team lead at a fitness-coaching startup notices that a colleague plugs a custom sound source into their Windows video app and never checks whether the step worked. In the Zoom Video SDK for Windows, that step is `IZoomVideoSDKAudioHelper::setExternalAudioSource()`, which sets a virtual mic (an object supplying custom audio) as the audio source. It returns a `ZoomVideoSDKErrors` value, so the outcome can be checked.

The "Send Raw Audio" example in the Zoom plugin of anthropics/knowledge-work-plugins compares the value with `ZoomVideoSDKErrors_Success`. On failure it prints the error and returns, so `startAudio()` is never reached:

```cpp
ZoomVideoSDKErrors err = audioHelper->setExternalAudioSource(virtualMic);
if (err != ZoomVideoSDKErrors_Success) {
    std::cout << "setExternalAudioSource failed: " << err << std::endl;
    return;
}
audioHelper->startAudio();
```

The lead asks for the same check before approving the change.